**Why not just run all of my Claude API agent's bash calls concurrently? Most of them are only searches.**

Because "most" isn't "all", and your harness, the code that executes Claude's tool calls, can't tell which is which. Through bash, a parallel-safe `grep` and a parallel-unsafe `git push` are both opaque command strings of the same shape, so the harness must serialize them, running one after another.

To get concurrency, expose the searches as dedicated read-only tools such as `glob` and `grep`. Those can be marked parallel-safe in the harness, which then knows from the tool being called that the action can run alongside others. Whatever stays in bash still has to be serialized.